`switchMicrophone(micId)` and `switchSpeaker(speakerId)` change audio devices in the Zoom Video SDK for Web. The first changes the microphone and the second changes the speaker. They are methods of `stream`, the media stream that `client.getMediaStream()` supplies after `join()` completes, and the partner-built Zoom plugin's architecture guide shows both of them called with `await`.

```javascript
// Switch microphone/speaker
await stream.switchMicrophone(micId);
await stream.switchSpeaker(speakerId);
```